**Our old Claude API key hit its expiry date. I assumed I could just hit the enable endpoint and keep using it, same as for the one we archived. Right?**

No, neither of those keys can come back that way. The Claude API's Enable API Key endpoint, `POST /v1/organizations/api_keys/{api_key_id}/enable`, exists to turn a disabled key back on and set its `status` to `active`. Expired keys and archived keys fall outside what it can do: an API key in either condition can't be turned back on.

Disabled, archived and expired are easy to lump together, but only the first is reversible with this call. Even among disabled keys there is one exception, since a disabled Admin API key can be re-enabled only in the Console.